Contract redlining and marketing content reviews are among the most tedious processes that Anthropic's own legal team faces, and the team uses Claude to accelerate them. How it does so is one of the topics in Anthropic's deployment guide for the legal industry, a practical rollout guide for legal leaders that the company announced in May 2026.